**Recent use doesn't protect a late result from a 404**

Having just sent a successful request on a server-stored conversation is no guarantee that the next one will work. With message threads on the Claude Messages API (the beta `thread` field, header `message-threads-2026-08-12`), a continue request delivering an async tool's result may still fail with HTTP 404. Error handling therefore belongs around each request that sends a late result, not only around those that follow a long idle period. The code to check for in the error body is `thread_not_found`.